Turning a Go function into a tool that Claude can call through the SDK's beta tool runner starts with the function's shape. It accepts a context and a typed input, and it returns result content plus an error:

```go
func(ctx context.Context, input SearchDocumentsInput) (anthropic.BetaToolResultBlockParamContentUnion, error)
```

`SearchDocumentsInput` stands for whatever input type the program defines. A handler of this form is passed third, after the tool's name and description, to `toolrunner.NewBetaToolFromJSONSchema(name, description, handler)`. That constructor yields the tool together with an error to check.